**Q: I'm new to all this and like to know what's coming before I run something. When I use `/new-sdk-app` from the Agent SDK Development Plugin, what will it ask me to decide?**

The `/new-sdk-app` command, which creates a new Claude Agent SDK application, interactively asks about five things:

1. The language, either TypeScript or Python.
2. The project name, if you did not provide one when running the command.
3. The agent type: coding, business or custom.
4. The starting point: minimal, basic or a specific example.
5. Your tooling preferences: npm, yarn or pnpm, or else pip or poetry.

For a code review agent, sample answers would be TypeScript, a coding agent, and a basic agent with common features.